**Staying on the default storage, changing who reviews**

An industrial robotics startup generates motion-planning code with Claude. Its workspace uses the default setup, in which Anthropic stores encrypted copies of prompts and responses. The developer is content with that and has no wish to move storage, yet he would like flagged cases to be handled by colleagues who know the codebase.

Enterprise Data Controls on Claude Platform fits. It offers two options on Anthropic-managed storage: turning off Anthropic Human Review, or using a customer-managed key, meaning an encryption key held in the organization's own key management service. The first addresses his goal, and either one can turn on Access Transparency.

The startup gets these controls by accepting the EFS and Enterprise Data Controls terms. A workspace on Anthropic-managed storage still isn't on Enterprise Frontier Safeguards (EFS), the beta Zero Data Retention offering, because EFS requires the organization's own bucket.